**Zoom error codes 300 and 200 each have two meanings**

Code `300` and code `200` both appear twice in the table of Zoom error codes in the Zoom plugin's common-errors reference, found in Anthropic's knowledge-work-plugins repository. The code is the number Zoom returns in the JSON body of a failed REST API call.

| Code | HTTP | Meaning |
|---|---|---|
| `300` | 400 | Invalid request (bad JSON, validation error) |
| `300` | 404 | Meeting not found |
| `200` | 401 | Invalid credentials |
| `200` | 429 | Rate limit exceeded |

The HTTP status separates the two meanings of each code.